A developer building a change log for her company's Claude admins gets a crash whenever a certain settings change comes through. Her code treats every before-and-after value as a single string.

In the Compliance API feed (`GET /v1/compliance/activities`), a `claude_organization_settings_updated` activity has an `updates` array of changed settings. In an entry, `previous_value` is the setting's value immediately before the change and `current_value` is its value immediately after. The value type depends on the entry. For `name`, the organization name, both are a string or null:

```json
{
  "type": "name",
  "previous_value": "Northwind Labs",
  "current_value": "Northwind Research"
}
```

For `capabilities`, the organization capabilities setting, both are an array of strings or null. Her fix is to check each entry's `type` before formatting, render `capabilities` values as lists, and handle missing or null values, since both fields are optional.